A 404 from the messages endpoint of a remote (cloud) session in the Claude Compliance API can simply reflect timing. Before the session starts, while provisioning is under way, no transcript exists to return. If the session's state is `pending`, that explains the response, which differs from the usual 404 for a deleted or nonexistent ID.